# How to assemble a short frontend prompt for Claude Opus 4.8

"AI slop" is what users call the generic look of machine-made interfaces. Claude Opus 4.8 needs less frontend design prompting than previous models to avoid it. For earlier models, Anthropic recommended a lengthier snippet in the frontend-design skill; Claude Opus 4.8 generates distinctive, creative front ends from more minimal guidance. A prompt can be built in two steps.

**Step 1. Add the aesthetics snippet.**

```text
<frontend_aesthetics>
NEVER use generic AI-generated aesthetics like overused font families (Inter, Roboto, Arial, system fonts), cliched color schemes (particularly purple gradients on white or dark backgrounds), predictable layouts and component patterns, and cookie-cutter design that lacks context-specific character. Use unique fonts, cohesive colors and themes, and animations for effects and micro-interactions.
</frontend_aesthetics>
```

This snippet works well together with a technique for variety, which is the next step.

**Step 2. Decide who picks the visual direction.**

*You pick it.* Write a concrete brief. Claude Opus 4.8 follows explicit specs precisely, so spell out the visual direction, the exact hex colors allowed, the typography, a corner radius such as 4px, the layout sections in order, and how buttons transition on hover.

*The user picks it.* Ask Claude Opus 4.8 to propose 4 distinct visual directions before building, each given as background hex, accent hex, typeface, and a one-line rationale. Tell it to have the user choose one and then implement only that direction. Proposing first breaks the model's default style, hands control to the user, and yields meaningfully different directions across runs. If your product previously relied on `temperature` for design variety, take this route.